Ten minutes before sending a plan comparison mockup to her directors, Sofia, who handles growth at a language-tutoring service, notices a monthly price she doesn't recognize. She never told Claude what the plans cost.

This can happen in Claude Design. Claude may not have every fact about a product, and real pricing is a typical example. When a fact is missing, Claude may ask for it, or it may make an assumption, so the absence of a question doesn't mean the details are right.

Sofia should always review Claude's work and check the details before she shares a design. Here, she reads each screen against the real price list and corrects the figure, either by double-clicking the text on the canvas to retype it or by giving Claude the right prices in the conversation.